**One line or a full estimate: two ways to announce an eval run**

Before a full eval of a Claude-powered app starts, the person responsible for it should be told what is about to run and should agree. The announcement takes one of two forms, and both draw on the pilot, an earlier trial over M of the N cases.

**The short form** gives scope and time:

> N cases × R reps on `<model>`, ~Z minutes

R counts repetitions of each case. Z is the pilot's wall-clock time multiplied by N/M. A yes to this line is the go-ahead.

**The long form** replaces that line when someone asks what the run will cost or sets a budget. It is built from the `usage` recorded on the pilot's rows and from nothing else. Historical logs and dataset medians commonly miss by 2-4×, since the eval's own mode flags, cache state, agentic turn count and retries are absent from them.

The long form also exposes its arithmetic, which lets a reader check each assumption. It lists:

- the pilot's case count M;
- median input and output tokens, with the range;
- the model's input and output prices in $/MTok;
- cost per case C, with low and high values;
- the total, `N cases × R reps × C`, with its range and the expected minutes.

Approval attaches to the N and R in that formula. Those are the counts to run, and if either one changes, the estimate is presented again. When the full run has finished, the measured cost takes the place of the projection everywhere the projection was written down.